**Zeroing out a swap clearing account in TRES Finance**

When swaps pass through a clearing account in TRES Finance and the account does not net to zero, the fiat values on the swap legs can be repriced under ASC 845, the standard on Nonmonetary Transactions. For Claude Code users, this job is handled by a skill in the TRES Finance plugin, published in the anthropics/claude-plugins-community repository on GitHub. Its name is tres-asc845-swap-reprice-skill.